**Is the role argument always called `role`?**

*I'm writing a thin wrapper over the Anthropic Admin API in Python and wanted to forward one `role=` kwarg to everything.*

That won't map cleanly, because the parameter name changes with the resource. Under `client.beta.organization`:

| Call | Role argument |
| --- | --- |
| `users.update` | `role="developer"` |
| `invites.create` | `role="developer"` |
| `service_accounts.create` | `organization_role="developer"` |
| `workspaces.members.add` | `workspace_role="workspace_developer"` |
| `service_accounts.workspaces.add` | `workspace_role="workspace_developer"` |

The value changes as well: the two workspace calls use `"workspace_developer"`, where the organization-level calls use `"developer"`. Your wrapper also has to account for credentials, since the service account calls reject API keys and require an `org:admin` OAuth token.